An analytics dashboard lets Claude launch exports that take minutes. The developer needs one rule for telling Claude "still going" apart from "finished".

Async tools on the Claude Messages API (Claude Opus 4.8 and newer) use the `status` field of the `tool_result` block for this. A running result has `status: "running"` and leaves the call open:

```json
{ "type": "tool_result", "tool_use_id": "toolu_01", "content": "Export started.", "status": "running" }
```

A final result is any other `tool_result` block, for example one without `status`, and it ends the call:

```json
{ "type": "tool_result", "tool_use_id": "toolu_01", "content": "Export finished." }
```

An acknowledgement that omits the status therefore counts as final, even if its text says the export is underway. The request also declares the wait tool, `{ "type": "wait_20261101", "name": "wait" }`, which Claude calls when it has nothing else to do or say until a result arrives.